# Troubleshooting: MCP Error -32021 Naming `io.modelcontextprotocol/tasks`

**Symptom.** An MCP client sends `tools/call` and receives this error:

```jsonc
{
  "jsonrpc": "2.0",
  "id": 1,
  "error": {
    "code": -32021,
    "message": "Missing required client capability",
    "data": {
      "requiredCapabilities": {
        "extensions": {
          "io.modelcontextprotocol/tasks": {}
        }
      }
    }
  }
}
```

**Cause.** Code `-32021` means Missing Required Client Capability. Here the missing capability is the MCP Tasks extension, which lets a server return a `CreateTaskResult` (a task to poll) instead of a final result. Under SEP-2663 (created 2026-04-27, Final), a server MUST send this error when it cannot service the request without creating a task and the client did not declare the extension. The error indicates which extension is required. The message text shown is non-normative, so the code and the `data` field are the parts to inspect.

**"The client declared it earlier."** An earlier declaration does not count. The server MUST NOT return `CreateTaskResult` unless the capability was included on the very request it is answering, regardless of prior declarations.

**Fix.** If the client implements tasks, add the extension to the per-request capabilities, in the form updated by SEP-2575 (Make MCP Stateless):

```jsonc
"params": {
  "_meta": {
    "io.modelcontextprotocol/clientCapabilities": {
      "extensions": {
        "io.modelcontextprotocol/tasks": {}
      }
    }
  }
}
```

Check every code path that builds a `tools/call` request, since the server evaluates the declaration request by request. SEP-2663 is kept as a historical record, so confirm the details against the current MCP specification.